**Reading an agent definition line by line: GitHub MCP in Claude Managed Agents**

The Python call below creates an agent for Claude Managed Agents, which is in beta. MCP servers supply extra tools to an agent, and the GitHub MCP server is how an agent makes pull requests.

```python
agent = client.beta.agents.create(
    name="Code Reviewer",
    model="claude-opus-5-6",
    system="You are a code review assistant with access to GitHub.",
    mcp_servers=[
        {"type": "url", "name": "github", "url": "https://api.githubcopilot.com/mcp/"},
    ],
    tools=[
        {
            "type": "agent_toolset_20260401",
            "configs": [
                {"name": "web_search", "enabled": False},
                {"name": "web_fetch", "enabled": False},
            ],
        },
        {"type": "mcp_toolset", "mcp_server_name": "github"},
    ],
)
```

**`mcp_servers`** declares the server by type, name and URL. Look for a credential and you will find none, since the agent definition keeps the address but no authentication token.

**The first `tools` entry** is the `agent_toolset_20260401` toolset. Its `configs` list addresses tools one at a time by `name`, and `"enabled": False` turns one off. Here `web_search` and `web_fetch` are disabled.

**The second `tools` entry** is an `mcp_toolset`. Its `mcp_server_name` value, `"github"`, matches the `name` given in `mcp_servers`.

**What is missing** is the repository. Code reaches the sandbox separately, as a `github_repository` resource mounted when a session is created, which gives the agent a clone to read.

**One consequence of declaring the server** shows up only at session creation. If the environment is `limited` and the server's host is not in `allowed_hosts`, the request fails with a 400 error. Setting `allow_mcp_servers` to `true` in the environment's networking disables that check.